Someone working in Anthropic's agent-sdk-workshop repository may want an agent whose job isn't chief-of-staff work, customer support, SRE or account intelligence. Those four use cases already have breakouts, meaning runnable agent scenarios that attendees tinker with during the workshop. For a use case that none of the four covers, the route is to add a new breakout to the repository, with a scenario, data and configuration of its own.